**How wide is the blast radius of one exposed Tunnels API key? We run several research preview MCP tunnels in Claude Enterprise, and I need to warn teams about downtime.**

Warn all of them. After an Owner revokes each active key (**Tunnels** page, **Manage keys** under **Tunnels API**), each tunnel's **Beta token** is treated as exposed. A Beta token has no **Revoke**, so the Owner rotates it, and the rotation disconnects the tunnel clients that use that token. The Owner also contacts your Anthropic account team.

Any tunnel marked "This is a beta tunnel" is hit harder, since it follows the beta tunnel steps, which archive it permanently. Finish by checking each tunnel. If a cluster, host or Owner's account could also be exposed, respond to a compromised MCP tunnel before the Beta token work.